To get from a sketch, a screenshot or a few plain sentences to an interactive prototype of an interface, the tool to use is Claude Design. There are three places to reach it: any conversation with Claude, the Artifacts tab, and its own space at claude.ai/design. Claude creates the prototype as an artifact, and from there a person can change it directly, share it with teammates, or pass it to the coding tool Claude Code for the build.